A plant geneticist re-explains her project whenever she starts a chat, falls behind on the literature, and has no way to judge whether a newly released model is any better for her tasks. She would take a course if it left her with working tools.

In AI Fluency for Scientists (beta), a Claude Academy course for working life scientists, learners build three things that answer those complaints. The first is a workspace in which Claude already knows their research, so the explaining stops. The second is an agent that finds new papers in their field and reports to them every week. The third is a five-task benchmark that shows whether a new model does their work better, which matters because public scores reveal little about one person's own tasks.